**My manager wants a cost estimate for Claude Fable 5.1. What are the rates, and is there a cheaper way to run bulk jobs?**

Base pricing for Claude Fable 5.1 is $10 for each million input tokens and $50 for each million output tokens (you'll see a million tokens abbreviated as MTok). For bulk work, the Batch API cuts both rates by 50%, which comes to $5 per million in and $25 per million out. As an example, a job that sends 2 million tokens and generates 1 million costs $20 plus $50, or $70, at base rates. The same token counts through the Batch API cost $35.